A retailer's inventory-forecasting group uses Claude through Google Cloud, while its customer chat group uses Claude through AWS. Both want traces of their Claude requests in a shared monitoring tool, and each asks how to reach the settings.

Both need an OpenTelemetry destination, the configuration that gives the API an observability endpoint and its credentials. The route to it depends on the platform.

On Claude Models on Google Cloud (Anthropic managed), the IAM role decides what a person can do:

- `roles/claude.admin` allows opening the Console and adding and changing destinations.
- `roles/claude.user` allows viewing destinations with the API.

The forecasting engineer who sets up the destination therefore needs `roles/claude.admin`, and teammates who only inspect it can do so with `roles/claude.user`.

On Claude Platform on AWS, the chat group signs in to the Console through the AWS Console.